`gke` is a top-level key that tells the `cma-sandboxes` Helm chart (Claude Managed Agents, beta) how DNS works on a Google Kubernetes Engine cluster. Cloud DNS, which Autopilot clusters use, takes the first form below whether or not NodeLocal DNSCache is present. kube-dns with NodeLocal DNSCache, the default on new Standard clusters, takes the second. kube-dns with no cache needs nothing.

```yaml
gke: {dns: cloudDns}
```

```yaml
gke: {dns: nodeLocalCache, kubeDnsUpstreamIP: <address>}
```

Omitting the key on a new Standard cluster with default setup lets the install pass but leaves sandboxes unable to resolve hostnames.